**Q: Isn't PowerShell in Claude Code a Windows-only thing? I'm on a Mac.**

It works on macOS too. Claude Code's PowerShell tool lets Claude run PowerShell commands natively, and the platform only changes how it gets switched on.

On Windows without Git Bash, the tool is enabled automatically. On Linux, macOS, and WSL it is opt-in, and it requires PowerShell 7 or later. On your Mac that means two steps. First install `pwsh` and make sure it is on your `PATH`. Then opt in by setting this variable in your environment or in the `env` block of `settings.json`:

```
CLAUDE_CODE_USE_POWERSHELL_TOOL=1
```